**Q: Update Session URL for Managed Agents on Claude Platform on AWS?**

Send a POST request to this address:

```
https://aws-external-anthropic.$AWS_REGION.api.aws/v1/sessions/$SESSION_ID
```

The AWS region sits inside the hostname, between `aws-external-anthropic.` and `.api.aws`, so `$AWS_REGION` has to be set before the URL is complete. After the host comes the same path that the direct Claude API uses at `api.anthropic.com`: `/v1/sessions/` followed by the ID of the session you want to change.

Update Session belongs to the Managed Agents beta, and Anthropic's example call to this URL includes `anthropic-beta: managed-agents-2026-04-01`. That call is signed with AWS SigV4 and names the workspace in an `anthropic-workspace-id` header.